A message still waiting its turn when a client reconnects to Claude Managed Agents can appear twice: in the history as a queued event, then on the live stream after processing. The streamed copy is the one to keep. If the client stored the ID during the history pass, duplicate filtering would throw that copy away. The sign of a queued event is an empty `processed_at`, so Python code skips it before touching the set of known IDs:

```python
if not ev.processed_at:
    continue  # do not add ev.id to seen
```